A client's former spouse is still listed to inherit a retirement account, and the advisor's assistant would like to save time by having new paperwork and a tweak to the trust wording ready for the meeting. The estate-and-tax-brief skill, one of the workflows in Anthropic's Claude for Financial Advisors plugin, does not produce those. Its out-of-scope list includes "No drafting," and it tells Claude never to draft or amend trust language, beneficiary forms, or other estate documents.

What the skill does with this situation is surface it. An ex-spouse still on file is one of its examples of a High-priority flag, because it would actively misdirect an asset. The flag ends by recommending that the advisor involve the household's estate attorney before advising the client, and it can become a CRM follow-up task if the advisor approves one.